Sending the same cached system prompt twice and printing the usage each time is a simple way to check Claude API prompt caching from Ruby. The response's `usage` object has one field for cache creation and one for cache reads. Their names in the Anthropic Ruby SDK are `cache_creation_input_tokens` and `cache_read_input_tokens`.

```ruby
2.times do
  message = client.messages.create(
    model: :"claude-opus-5-6",
    max_tokens: 16000,
    system_: [{ type: "text", text: long_system_prompt, cache_control: { type: "ephemeral" } }],
    messages: [{ role: "user", content: "Give me three takeaways" }]
  )
  p [message.usage.cache_creation_input_tokens, message.usage.cache_read_input_tokens]
end
```